A booking app that wants Claude to check room availability has to supply that capability itself. Its developer writes a schema for the check, executes the database query or HTTP call when Claude requests it, and hands the outcome back. The same arrangement would cover writing a confirmation file. On the Claude API this is the most common kind of tool use, making up the vast majority of traffic, and tools built this way are called user-defined tools.